**Q: Several of our flags are aliases, negated forms or deprecated names for one setting. I believe Claude Security's audit collapses them for analysis but reports the names users type. True?**

True. The Configuration Interaction Audit in the Claude Security plugin for Claude Code normalizes options to internal state variables, because aliases, negated forms and deprecated names often map several user-facing options onto one internal flag. Interactions happen between the internal variables, and reports map back to the user-facing names. For each option, Claude is told to record its user-facing names, internal variable, type, default value, the validation applied to it, and its read sites (the places where the code reads it).